The "We Are / We Are Not" table is what the Brand Voice plugin's guideline template calls "the foundational brand identity anchor." Brand Voice is a Tribe AI plugin for Claude Cowork. The table has two columns: each row puts a voice attribute with a brief description on the left and its counterpart, the thing to avoid, on the right. The template states that voice is constant and doesn't change by channel or audience.